**We're trying to move a healthcare prototype into production. Has Anthropic put out anything where a customer talks honestly about doing that with Claude, failures included?**

One match is the on-demand Anthropic webinar "From 0 to 1: How Zingage Built AI-Powered Home Care on Claude." Victor Hunt, co-founder and CEO of the home care platform Zingage, explains how his company architected and deployed Claude across 400+ agencies, going from prototype to production in regulated healthcare. Anthropic's outline of the session says it covers what worked, what didn't, and how the team built trust in a high-stakes care delivery context. Hunt is joined by two Anthropic speakers, Araba Koomson (Account Executive) and William Hu (Applied AI).